A small script at a beekeeping-log app watches the Claude API bill every hour and texts the founder when spending jumps, her way of spotting a stolen key. It reacts only after someone has already used the key.

IP allowlisting on Claude Platform works earlier. The organization lists the IP ranges it trusts, and covered requests are accepted only from those ranges. A leaked key becomes much harder for an attacker to use, which can prevent data leaks and lower the chance of paying for abusive use. An organization admin or owner turns on the **IP allowlist** toggle on the Security page of the Claude Console, adds the servers' public addresses, and saves.

The feature is in beta under her agreement with Anthropic, such as the Commercial Terms of Service and the Service Specific Terms. Its settings and behavior can change during the beta.